A recruiting software company runs a nightly check of Anthropic access events. The script always prefixes byte `0x01` before hashing, and recent events have begun failing even though they look ordinary.

The fix is the rebuild rule of the Access Transparency transparency log, a beta feature that eligible customers use through the Claude Compliance API. A leaf entry is a version byte plus the event's canonical JSON. Rebuild it under each version whose fields include every optional field the served event has as a string, under every version when there is none, and under no other:

- Without `user_profile_id`: build both `0x01` and `0x02` entries. The JSON is identical and only the first byte differs.
- With `user_profile_id` as a string: build only `0x02`.

Hash each candidate as `SHA-256(0x00 || entry)`. The event verifies if its inclusion proof, the evidence that the leaf is in the log, matches any one candidate.